`joinSession(sessionName:userName:)` is the Swift function defined by the iOS Session Join Pattern, an example for the Zoom Video SDK in the Zoom plugin for Claude. Declared `async throws`, it fetches a token, initializes the SDK, sets the delegate, joins the session, and finally starts audio and video.

```swift
func joinSession(sessionName: String, userName: String) async throws {
  let token = try await tokenClient.fetchVideoToken(sessionName: sessionName, userName: userName)

  try videoSDK.initialize(with: initParams)
  videoSDK.delegate = self

  try videoSDK.joinSession(
    sessionName: sessionName,
    userName: userName,
    token: token
  )

  try videoSDK.audioHelper.startAudio()
  try videoSDK.videoHelper.startVideo()
}
```